Staff at a water district leave on Friday afternoon and find themselves signed out of Claude on Monday morning. Their IT lead remembers entering 72 hours as the allowed inactivity period long ago and seeing no effect, so she assumed a full day was the ceiling.

That was true before release 2026.08.26.1 of Claude for Government. The release changed the "Session idle timeout" setting so that a tenant admin could set it as high as 96 hours (5,760 minutes). The default stayed at 24 hours.

It also affected values saved earlier. A tenant value above 24 hours had been ignored until that release and then began to apply, up to 96 hours. A 72-hour value still saved for her tenant would therefore have come into force. As a tenant admin, she should review the saved value and set the period she wants, no higher than 5,760 minutes.